**Shortest way to make Claude Sonnet 5 less wordy?**

**Answer:** Put an explicit instruction in your prompt. This wording is a good starting point:

```text
Provide concise, focused responses. Skip non-essential context, and keep examples minimal.
```

A general instruction may leave a particular habit in place, such as over-explaining. You can add further instructions aimed at that habit, and the form you choose matters. With Claude Sonnet 5, positive examples tend to be more effective than negative ones: include a sample reply written at the level of concision you want. Showing bad answers, or listing things the model must not do, tends to work less well than demonstrating the style you're after.